Anthropic's Enterprise AI Transformation Guide notes that even well-designed AI pilots encounter obstacles, and it outlines four of the most prevalent: user resistance and adoption gaps, data quality and availability issues, integration complexity with legacy systems, and scope creep. According to the guide, anticipating common challenges and preparing response strategies prevents minor issues from derailing valuable initiatives.